When a trade secret question involves someone who left the company, such as a former engineer who took notes on a model architecture to a competitor, seven points are worth gathering: who the new employer is, whether the work overlaps, when the person departed, which documents were taken (and whether they came back), what access logs show, the recruiting channels, and the assignment and invention-assignment agreements. Anthropic's claude-for-legal repository lists these in the misappropriation step of `/ip-legal:infringement-triage`, which has Claude examine them.